Terraform support for Claude Platform comes from Anthropic's official provider, `anthropics/anthropic`. It offers declarative management of Claude Platform resources, with workspaces and agents as two examples of what it can manage as code. The provider is one of four kinds of official tooling for building with the Claude API, next to the `ant` CLI, the client SDKs, and the libraries and integrations for other frameworks.